Leaving a Slack discussion, opening a Claude chat window and pasting in messages as background is one way to get Claude's help with team work. Teams on Team or Enterprise accounts can skip those steps by adding Claude to the channel itself, so that it is already in the workspace and following along when someone needs it. This way of working is called Claude Tag.